**The federation JWT in Linked billing**

The federation JWT is the token from your identity provider that a Linked billing back end presents to federation so that it can call the Claude API as its operator service account. Linked billing is a beta feature of Claude Platform OAuth. The token's audience has to be the one your federation rule specifies, and a rule whose audience is left blank expects `https://api.anthropic.com`. Write the token to a file and put that file's path in the `ANTHROPIC_IDENTITY_TOKEN_FILE` environment variable, which is where the Anthropic SDK and CLI look for it.